**A teammate wants to pin our CDN tokens for the whole chat so image URLs never change. Is that needed for preserved thinking?**

Not for the URL's sake. The Claude API's preserved-thinking check, which confirms that the conversation before a replayed `thinking` block is unchanged, compares an image's or document's bytes and not the URL string. A rotated or re-signed URL that serves the same bytes is fine.

What does break it is a URL-sourced block that changed, or bytes that differ from the first fetch. That is diagnosed as pattern `image_url_resigned`, kind `media_content_changed`, and the diff shows `content[j] (image) changed`. Look at re-signing and re-upload code if you see it. For content referenced across turns, send a `file_id` or base64 from the first request.